The Claude API text editor tool has four commands: `view`, `str_replace`, `create` and `insert`. The `view` command examines a file or lists a directory, `str_replace` swaps a specific string for a new one, `create` makes a file, and `insert` adds text at a specific line number. Claude chooses which command to send, and the developer's application must handle each of them.